**After each self-hosted Claude Managed Agents session, do I need a host job that copies memory files out of the container and wipes the folders? Each session gets its own container.**

You can skip that job, and the host bind mount it would rely on. The SDK's `EnvironmentWorker` uploads the agent's memory changes to the store before the sandbox exits, and once the container is discarded there's nothing left to clean up. The image itself only has to provide a writable `/mnt/memory`, under which the worker creates each store's directory.

The exception is stopping early. The upload still runs only when the container receives a signal, such as SIGTERM, that your entrypoint converts into cancelling the worker. A kill skips teardown altogether, and unsynced edits are lost.